Not every allowed tool request to a user's computer traces back to an approval in the user's Claude app. In remote session messages from Anthropic's Compliance API, a Control block with `subtype` `remote_tool_call` marks a matched approval as `attested`. A request allowed some other way is `carried`, which leaves open whether a person agreed. One not sent as allowed is `ask`, covering requests to decline a call or report its fate. These are values of `approval_basis`, and more may be added. When the server forwards the request as the session wrote it, that field is null, along with `decision` and `caller_permission_mode`.